`Esc` in Claude Code stops the current response or tool call partway through a turn so that you can redirect Claude. The work completed up to that point is kept, and any messages you have queued are sent next. The key has other meanings in three situations. An open dialog is closed by `Esc`. A selected footer item, such as a row in the subagent panel below the prompt, is deselected and nothing is interrupted. On a permission prompt, `Esc` declines the action, which equals answering **No** without a comment.